One sign-in by a member can be relevant to several linked organizations under the same parent organization, yet the original event is recorded only once, at the parent level. The same holds for sign-outs and certain setting changes. So that each affected linked organization also has an entry, the Compliance API Activity Feed, served at `GET /v1/compliance/activities`, writes a per-organization duplicate with a distinct `id` and with `organization_id` set to the destination organization. These entries are called copies.